The `tres-rollup-review` skill is part of the TRES Finance plugin for Claude Code, a plugin for blockchain accounting workflows. It takes a fully specified rollup rule, which is a set of filters that claims matching sub-transactions in TRES Finance, and computes exactly which sub-transactions the rule will claim with every filter applied. Before the rule is created, it flags genuine problems: zero matches, overlap and config mistakes. The skill only measures impact and reports issues. It never executes mutations, and designing new rollups belongs to a separate skill, `tres-rollup-rules`.